BannerWise is the enterprise AI platform built by Banner Health, a nonprofit US health system, and it is powered by Claude Sonnet 4.5. The platform is available to 55,000+ employees across Banner's hospitals and medical offices in six states. It handles communications, content creation, knowledge retrieval and complex document analysis. Banner put BannerWise in the hands of every employee by the end of 2025.